Late in a valuation write-up, an associate needs to show four things: a ranking of peer companies, the steps that build up to the estimated value, how growth relates to price, and where the company sits among rivals. One style of picture will not serve them all.

Anthropic's anthropics/financial-services repository gives assignments in the chart-type guide of the initiating-coverage skill's Task 4 (Chart Generation):

- **Horizontal bar**: the valuation football field, a mandatory chart, and peer rankings.
- **Waterfall**: revenue bridges, margin analysis and DCF (discounted cash flow) build-up.
- **Scatter/bubble**: growth vs. valuation and competitive positioning.
- **2×2 matrix**: competitive positioning and product portfolio.

The associate's ranking gets horizontal bars, the build-up gets a waterfall, and growth against valuation gets a scatter or bubble chart. Competitive positioning appears under two types, so either a scatter/bubble chart or a 2×2 matrix fits it.